The terminal shows 401 when a developer at a pet-adoption site runs her first request for the cases Anthropic sends:

```python
import os
import anthropic

client = anthropic.Anthropic(api_key=os.environ["ANTHROPIC_ADMIN_KEY"])

for case in client.beta.compliance.review.cases.list(limit=100):
    print(case.id)
```

This Python code calls the Safety Cases API, a beta part of the Compliance API, on Claude Platform. `ANTHROPIC_ADMIN_KEY` holds a Console Admin API key. A 401, 403, or 404 means that the key can't list Safety Cases, and she should work through these steps in order:

1. Check that the whole key was sent.
2. Have an organization admin create another Console Admin API key, then try again.
3. Read the new result. A 200, even with an empty list, means that the key works. A 403 or 404 with the new key means that the API isn't available to the organization.

Delete any keys left over that aren't needed.